**Worked Example: A Quarterly P&L and Its Variances**

An accountant has to prepare a quarterly P&L (profit and loss statement) and explain why expenses differ from budget. She uses the Finance plugin for Claude.

*Getting the data in.* Her first choice is how the numbers reach Claude. The Finance plugin lets users connect an ERP (enterprise resource planning system), a data warehouse and spreadsheet tools via MCP (Model Context Protocol) for direct data access. It also accepts pasted data and uploaded files. Having no connection set up, she uploads her files and pastes the budget figures.

*Building the statement.* Preparing a monthly or quarterly P&L is one of the stated uses of the financial-statements skill, as is closing the books. The skill generates income statements, balance sheets and cash flow statements, with period-over-period comparison and variance analysis. She asks for the income statement for the quarter, compared with the previous quarter.

*Explaining the gap.* For the budget question she turns to the variance-analysis skill. Its job is to decompose financial variances into drivers, supported by narrative explanations and waterfall analysis. Budget vs. actual is one of its uses, along with period-over-period changes and revenue or expense variances, so her expense question fits.

*Before it is reported.* She sends the statement and the variance explanation for review, because the plugin's listing says all outputs should be reviewed by qualified financial professionals before use in reporting or filings.